**Q: A colleague told me Twinkle Hub can drill into Taiwan's gazette far enough to find one motion and see who signed on to it. Is that accurate?**

Your colleague is right. The Twinkle Hub listing in the Claude marketplace describes full-text gazette search for Taiwan that goes down to a single motion, with its proposers and co-signers.

Gazette search is one part of Twinkle Hub's Taiwan parliamentary coverage. The other parts are parliamentary bills, interpellations, floor votes and attendance. Among the typical uses that the listing names for the service is tracking what an elected representative has said and proposed.